An administrator at a marketing agency switched off the design and slide tools last quarter and assumes that old mockups can't leave a laptop in a backup file. In Claude Desktop on third-party (3P), that assumption is wrong while export is on.

From version 18.19841.0, the export zip that `exportEnabled` allows includes designs and slide decks even while `artifactsEnabled`, `artifactsDesignEnabled`, or `artifactsSlidesEnabled` is off. Comments are left out. For each design or deck, the file holds the files of up to five saves and its uploads, which can include content that the user has since removed. It also holds the contents of the design's or deck's own database, where a script in it can store data.

To stop these exports, the administrator turns off `exportEnabled`. Setting `allowedOrganizationUuids` limits the file to sessions, their files, and project names and instructions.